# Briefing: The zoom-cobrowse-sdk Skill

**What it is.** Anthropic's knowledge-work-plugins GitHub repository contains a partner-built Zoom plugin for Claude, made for planning, building and debugging Zoom integrations. One of its skills, zoom-cobrowse-sdk, is a reference for web development with the Zoom Cobrowse SDK, a library that lets a support agent view a customer's browser activity live.

**When it applies.** The skill is meant to be used after routing to a collaborative-support workflow, once implementation detail is needed. Its description names five kinds of work: browser co-browsing, annotation tools, privacy masking, remote assist and PIN-based session sharing.

**How it is declared.** The skill is marked as not user-invocable and lists six trigger phrases. These lines come from its front matter:

```yaml
name: zoom-cobrowse-sdk
user-invocable: false
triggers:
  - "cobrowse"
  - "co-browse"
  - "collaborative browsing"
  - "agent assist"
  - "customer support screen share"
  - "zoom cobrowse"
```

**Its critical rule.** Under the heading "Read This First (Critical)", the skill addresses demos that involve both a customer and an agent. The PIN delivered by the customer SDK event `pincode_updated` is to be treated as the only user-facing PIN. The interface should show one clearly labeled value, with "Support PIN" given as an example label, and the agent should join with that same PIN. Provisional or debug PINs that exist in backend pre-start records must not be exposed to users.